Claude for K-12 Academy offers free AI fluency content, including courses, guides, and classroom workflows. Its audience is K-12 teachers, coaches, and district teams. Anthropic updated Claude for K-12 Academy for back-to-school in August 2026 and announced the update on the day Claude for Teachers became available to U.S. schools and districts.